If a Windows or macOS computer has not been prepared for Microsoft's native sign-in component, Claude Desktop on 3P cannot complete a Microsoft Entra ID sign-in that is configured to use the broker. The device-level requirements differ by platform: a Mac needs the Intune Company Portal app and the Enterprise SSO configuration profile, and a Windows PC needs to be Entra joined or registered. An unmet device requirement of this kind is what lies behind the sign-in error "The OS identity broker is unavailable".